A quote line can sometimes start from a part that is already modelled. When the customer or the estimator names a different prior part's model as the starting point, step 7, path B, of the `rfq-to-quote` skill adapts that model with parameters taken from the customer's drawing. An engineer exploring designs needs the same move repeated for each variant of a base model, which `design-space-explore` does at step 4 from its variant plan. Both save the result in a new document and leave the original unwritten, using the procedure in Claude for Manufacturing's `adapt-prior-model.md`.